The `configs-create` skill in the LaunchDarkly plugin for Claude creates and configures configs in LaunchDarkly. It helps the user choose between agent mode and completion mode and then create the config. The skill also helps add variations with models and prompts, and it helps verify the setup.